**Q: First time running `setup.sh` from the Claude apps gateway AWS bundle, and it never created the ECS service or the load balancer. Did it break?**

Most likely it is waiting on input from you. The script in `examples/gateway/aws` needs two things before the first deploy: the Okta OIDC client secret stored in AWS Secrets Manager, and the ACM certificate. If either one is missing, it skips the ECS/ALB deploy, names the missing inputs, and prints the `create-secret` command.

Check the output to see which input it named, make sure both exist, and run the script again. Read the end of the output too, because when `setup.sh` finishes it prints the manual steps that remain.